**MCP mock files: `evals/mocks/<server>/<tool>.md`**

`evals/mocks/<server>/<tool>.md` is where a suite-wide MCP mock lives for `claude plugin eval` in Claude Code v2.1.269 or later. Each Markdown file stands in for one MCP tool, and its body is the content the tool returns to Claude. Replace `<server>` with the server's name from the plugin's MCP configuration. A mock meant for just one case goes under that case's own `mocks/` directory. Mocks let you evaluate skills that call MCP tools with no real service behind them.